Writing a runbook for a furniture retailer's support bot, a developer needs steps for a brief administrative sign-in with the `ant` CLI that leave everyday commands on their usual login afterwards.

The catch is that an `ant auth login` naming a profile (a saved login) also makes it the active profile, so a privileged login leaves the privileged profile active. The runbook brackets the login with two commands:

```sh
ant profile list
ant auth login --profile admin --admin --base-url https://api.anthropic.com
ant profile activate <profile>
```

`ant profile list` comes first and marks the active profile with `*`. After the login (`--admin` needs `ant` 1.39.0 or later), `ant profile activate` takes the marked profile. If none was marked, or the privileged one was, it takes another profile from that list. Only when no other profile exists is `env -u ANTHROPIC_BASE_URL ant auth logout --all` used, which removes every profile and credential.